**Q: I'm new to the Anthropic Terraform provider and only care about spend limits for a handful of teammates. How do I look at just those people?**

Use the optional `user_ids` argument of the `anthropic_effective_spend_limits` data source. It restricts the report to the members you list, identified by tagged user ID, which has the form `user_...`. The list accepts at most 100 entries. An empty list matches nothing, so `user_ids = []` is not a way to ask for everyone.

```hcl
variable "team_user_ids" {
  type = list(string) # tagged IDs of the form user_...
}

data "anthropic_effective_spend_limits" "team" {
  user_ids = var.team_user_ids
}
```

The matching rows come back in the read-only `items` list.